Shipping as designed, shipping with a mitigation, and not shipping a component are the template choices A, B and C put before a decision-maker. They appear as 2-3 realistic options in a table whose columns are Option, Description, Risk reduction and Cost. One of them is then recommended in this form:

```markdown
**Recommended: Option [X]**

[Why. What risk remains. Why that's acceptable. Who accepts it.]

**If the answer is "not my call":** [Who decides, what they need to know]
```

Both templates belong to feature-risk-assessment, a skill in the Product Counsel plugin (`product-legal`) of Anthropic's `claude-for-legal` repository.